Projects that select models through named values from an SDK may find no entry for Claude Sonnet 5.6 in the version they have installed. Moving to the SDK's latest version supplies it. A migration to `claude-sonnet-5-6` in such a project therefore includes an SDK update, done to get the model's constant.